**For `pause_turn` under Resumable Messages, do I need my partial-block handling, and who executes the outstanding server tool calls?**

You can skip the partial-block logic for that stop. When a Claude API request enables Resumable Messages (beta) and uses server tools, a `pause_turn` response comes with `stop_details.resumption` and contains no incomplete block.

Execution is the API's job. Resume the turn with the response's token, and the API runs each server tool call that still lacks a result, apart from skipped calls. If the response has no token, follow the separate no-token handling.

One piece of state remains yours to pass along. If any response in the turn returned a `container` object, put the latest container ID on each resuming request.